**I keep confusing the `0x00` and `0x01` hash prefixes with leaf versions `0x01` and `0x02`. Which byte goes where?**

They are separate things in the Access Transparency transparency log (beta). The version byte is part of the entry: an entry is that byte followed by the UTF-8 bytes of the event's canonical JSON. The prefixes belong to RFC 6962 Merkle tree hashing and say whether a leaf or an interior node is being hashed.

```
entry         = version byte || UTF-8 canonical JSON
leaf hash     = SHA-256(0x00 || entry)
interior node = SHA-256(0x01 || left || right)
```

A version `0x02` leaf hash therefore covers `0x00`, then `0x02`, then the JSON. The `0x01` in the interior-node formula stays fixed and has no connection to leaf version `0x01`.